Alert policies in a Dagster+ deployment can be handled from a conversation with Claude through seven tools. Changes go through `create_or_update_alert_policy` and `delete_alert_policy`. Four tools have names starting with `get_`: `get_alert_policy`, `get_alert_policies_as_document`, `get_alert_policies_for_job` and `get_alert_policy_notifications`. The seventh is `list_alert_policies`. All of them come with Dagster+ MCP, a plugin listed in the Claude marketplace.